Everything at Nadia's small accounting-software company lives in one Postgres database, and she would rather keep her agent's conversation history there than add another storage system.

For agents built on the Claude Agent SDK for Python, the repository includes a reference adapter that fits. `postgres_session_store.py` defines `PostgresSessionStore`, an implementation of the `SessionStore` protocol, which mirrors session transcripts to a backend. It is backed by `asyncpg`, the native asyncio Postgres driver.

The adapter is not part of the installed SDK package, so Nadia copies the file into her project and installs the driver alongside the SDK:

```bash
pip install claude-agent-sdk asyncpg
```

It is reference code and is not maintained as production code. Before relying on it, she should validate her copy with `run_session_store_conformance`, load-test it, and size the `asyncpg` pool to at least her expected number of concurrent sessions.